**Design note: freshness and usage for custom Claude widgets on iPhone and iPad**

Anyone planning a custom widget in Claude for iOS, a beta feature on the Pro, Max, and Ultra plans, should account for four constraints on how current its content stays.

*iOS controls the schedule.* The operating system decides when a widget loads new data. A widget that you look at often can expect new data every 15 to 60 minutes, and the gap may be longer at certain times of day, for example at night.

*The Claude app needs a weekly visit.* This applies to a widget that uses a connected app, Claude, or your location, or that gets its content from a scheduled task or a chat. After about seven days without the app being opened, such a widget can stop getting new content and display "Update in Claude." Location readings stop after seven days. A scheduled task, however, keeps running until you delete it.

*Answers from Claude are capped and counted.* Each widget can ask Claude 30 times a day on each device, and after that it can say "Daily limit reached." Every answer counts toward your plan's usage limits, as do making the widget, changing it, and the safety checks that Claude can run on its actions.

*Movement-based updates need a broader permission.* Turning on Update when you move lets a location widget update as you change places. iOS then asks to always allow location. The choice covers all of your location widgets and allows location access in the background. iOS Settings lets you change this permission at any time.